`ignored event from org …` is a log line of the Linear × Claude Managed Agents bridge (`anthropics/claude-quickstarts`) that has two possible meanings: a different Linear workspace installed the bridge first, or the workspace that sent the event is not in `LINEAR_ALLOWED_ORG_IDS`. It is something to look for when "Thinking…" never appears in Linear. That symptom otherwise indicates that the Linear webhook is not reaching the bridge, so check the Linear app's webhook URL and confirm that the ngrok tunnel is up.